Suppose screenshots from turns 3, 8 and 12 are pruned from a Claude API computer use history on a model with preserved thinking, and the application must clean up invalid reasoning on its own. The cut-off is turn 3, the earliest removal: all `thinking` and `redacted_thinking` blocks after that screenshot go. This manual step is the route for requests with a `thinking.type` of `"between_tools"` or `"disabled"`, on a model that accepts the value, since the beta `prefix_mismatch_behavior` setting `"drop_block"` does not function with those types.